**Q: A colleague told me the Zoom WebSocket "recording stopped" event fires on a pause too, not just when the recording is over. Is that true?**

Your colleague is right. The WebSockets event reference in the partner-built Zoom plugin for Claude says `recording.stopped` is "Triggered when cloud recording stops (paused or ended)." Receiving it therefore does not by itself mean that the recording has ended. The plugin's sample looks like this:

```json
{
  "event": "recording.stopped",
  "payload": {
    "account_id": "abcD3ojkdbjfg",
    "object": {
      "id": 1234567890,
      "uuid": "abcdefgh-1234-5678-abcd-1234567890ab",
      "recording_start": "2024-01-25T10:01:00Z",
      "recording_end": "2024-01-25T11:00:00Z"
    }
  }
}
```

Its `payload.object` has four fields: `id`, `uuid`, `recording_start` and `recording_end`.